Marcus coaches at a gym that sells its own water bottles. He has a member's real post-workout selfie and wants her holding a bottle, in the same gym, looking like something she posted herself. He wonders which way the image request should be phrased.

The QuickDesign skill's avatar reference, in the quickdesign plugin of anthropics/claude-plugins-community, lists when edit-style prompts, which tell the model to modify the supplied photo, are the default for UGC (user-generated content) ads:

- The avatar is a real creator selfie or lifestyle photo.
- The setting doesn't change between that photo and the video segment.
- Only one local change is needed, such as a held product, a pose change or a state change.
- The user wants a real social post look, not an AI-generated render.

Marcus's request meets all four, so the prompt would start "Edit @Image1 to add...", with `@Image1` being the selfie.